**Q: Yikes, a mint event in our Compliance API feed says "wrong_subject". Did a live Claude Code session get a bad token?**

No live session was involved. That value comes from the `test_mint` field of a `ccr_agent_proxy_anthropic_oidc_token_minted` activity, and the field is set only when the token was minted by the gateway verification test. That test runs while an admin registers a custom-gateway audience.

The field has two test values. "wrong_subject" marks the probe token that the gateway must reject, and "right_subject" marks the control token that it must accept. Tokens that the Claude Code agent proxy mints for live sessions have an empty `test_mint`, so checking that field in results from `GET /v1/compliance/activities` separates test tokens from live ones.